**Telling Claude what each ticket category means**

A classifier prompt has to give Claude both the name of every class and a description of what falls into it. One way to do this is to pair a `<label>` element (the name) with a `<content>` element (the ticket types covered) and wrap the pair in `<category>`. Ten such XML blocks, from Billing Inquiries to General Inquiries, define the classes for insurance support tickets in "Classification with Claude", a Claude Cookbook guide published on May 19, 2024.

```xml
<category>
<label>Claims Disputes</label>
<content> Complaints about denied or underpaid claims Requests for reconsideration of claim decisions Inquiries about appealing a claim outcome
</content>
</category>
```